**Only the source ARN travels with Anthropic's calls**

The source ARN is the only source value sent when Anthropic calls your customer-managed encryption key (CMEK) on Claude Platform on AWS. That decides which of two similar key policy conditions belongs in the policy. Keep `aws:SourceArn`. Take out `aws:SourceAccount`, which causes the attach to fail, and take it out of both service principal statements rather than only one of them.